**Choosing log volume and labels for Claude Desktop telemetry**

Two telemetry choices became available to Claude for Government admins in release 2026.08.24.1, both under Config > Compliance and telemetry. To attach labels of their own to each record, admins got "Telemetry resource attributes (Claude Desktop)". To decide what share of the application event log from Claude Desktop reaches their telemetry collector, they got "Application event level (Claude Desktop)".